**Troubleshooting: Claude API latency results that are hard to interpret**

**The changed version differs only slightly from the current one.** Find the noise first. Run the unchanged setup twice on the eval (the project's test tasks with a quality check) and note how far its two runs differ. A smaller difference than that is reported as "can't tell", a different claim from "no change".

**It isn't clear how to measure the change at all.** A change that acts on the shape of traffic is measured from the logs. For a limit, count on recorded runs.

**Several changes were kept, and nobody knows which one mattered.** Two kinds of evidence can attribute the gain. If each change was measured alone, give its own ratio and label it that way. If the configuration came out of a search, report how the result shifts when that one change is taken away.

**A reader can't tell what the numbers refer to.** The assumptions are missing. Write down the scope, which wait was optimized and at what percentile, the quality bar, the cost limit and the platform. Add where and when the baseline was measured, since latency varies with traffic load and time of day.

**The write-up jumps between findings.** Reorder it. Open with today's speed, taken from logs or marked "not measured yet". Results follow, then what was assumed, where the time goes and what was tried. The last section covers what's left and names the next step.